**Questions and answers: picking a code execution version and platform for Claude**

*Which type string is the newest?*
The code execution tool, which lets Claude run Bash commands and work with files in a sandboxed container, has `code_execution_20260521` as its latest version. Two earlier versions are also current: `code_execution_20250825` and `code_execution_20260120`.

*How much work is it to switch from one of those three to another?*
You edit the `type` string in the tool definition. The response blocks are the same for all three, so a parser written for one handles the others. A Python tool list for the latest version looks like this:

```python
tools=[{"type": "code_execution_20260521", "name": "code_execution"}]
```

*Do I need a particular model or cloud?*
The tool is available on every model through the Messages API. That holds on four platforms: the Claude API, Claude Platform on AWS, Claude Models on Google Cloud (Anthropic managed) and Microsoft Foundry (hosted on Anthropic).

*Does every model get every capability?*
Claude Haiku 4.5 is an exception. It accepts all three type strings, but programmatic tool calling (calling your own tools from code inside the container) and REPL state persistence aren't available on it. The two newer versions therefore behave like `code_execution_20250825` on that model.

*Are these requests covered by zero data retention?*
They are not. A `/v1/messages` request with the `code_execution` tool is ineligible for zero data retention, since container data is kept for up to 30 days. The tool isn't eligible for HIPAA either.